Before recommending any add-on to his construction firm, Devendra, the IT lead, makes a list of how much of the company's project tracker it can reach. The firm uses Zoho Projects, and he is asked how broad Claude's connection to it is.

The Zoho Projects plugin for Claude provides 24 MCP tools, each a named operation on Zoho Projects data. They cover five kinds of objects:

- Portals: 2 tools, such as `getAllPortals`
- Projects: 6 tools, such as `createProject`
- Task lists: 6 tools, such as `updateTaskList`
- Tasks: 5 tools, such as `getTaskDetails`
- Phases: 5 tools, such as `getProjectPhases`

Those five groups add up to the full 24. Devendra can therefore report that the plugin spans portals, projects, task lists, tasks and phases, and he can compare that list with the parts of Zoho Projects that his site managers use.